**AWS SSO on a headless SSH host with Claude Desktop on 3P**

*Our Linux dev box has no browser. I assumed my in-app AWS sign-in would just carry over to Code sessions over SSH. Doesn't it?*

The SSH session signs in with the host's own credentials. When Claude Desktop on 3P is configured with `inferenceBedrockSsoRoleName` (the IAM Identity Center permission set, available since 1.6259.0), a Code session over SSH to a Linux or macOS host uses an AWS profile on that host. That profile must use the same AWS account and the same role as the app's configuration.

Each user creates such a profile on the host with this command:

```
aws configure sso --use-device-code
```

Your missing browser is no obstacle, because this command needs no browser on the host.